After an acquisition, a flight-school software company runs its bulk lesson generator in both Java and C#. A shared checklist for spotting unfinished lessons, written from raw JSON, matches neither codebase.

The company uses Resumable Messages, a Claude API beta (header `resumption-2026-10-08`), in the Message Batches API. A paused request is recognized by a few fields whose spelling depends on the SDK language:

| API field | Java, PHP | C#, Go |
| --- | --- | --- |
| `stop_details` | `stopDetails` | `StopDetails` |
| `resumption` | `resumption` | `Resumption` |
| `token` | `token` | `Token` |
| `content` | `content` | `Content` |

The Java service therefore reads `resumption` from `stopDetails` on each `succeeded` result's message, while the C# service reads `Resumption` from `StopDetails`. In both, a `type` of `available` means that the request paused. The token and the turn's content blocks then go back in a new batch.